Three sort entries with standard labels and explicit criteria accompany the exit ticket of a social studies lesson. They form a `cards` block that goes into the lesson plan once the exit ticket itself is pulled in. The ticket pairs a prompt for students with an optional collection note for the teacher, written as `{student: <exit-ticket prompt>, teacher?: <collection note>}`. In Anthropic's `k12-lesson-plan-creation` skill, that entry is registered in `lesson.json` as `shared.exit_ticket`.